**Q: What sections go into the social studies teacher plan that Anthropic's lesson differentiation skill produces?**

The template is in `references/social_studies.md`, the social studies reference file of the `k12-lesson-differentiation` skill in Anthropic's k12-teacher-skills GitHub repository. The teacher plan document has the id `teacher_plan`, runs to 3 pages at most, and is titled "Differentiation Plan: [Lesson Title]". Its sections come in this order:

1. Learning Objective
2. Differentiation Overview
3. Tier Design
4. Formative Check
5. Anchor Activity
6. Flexible Grouping
7. Why this works (1)
8. Why this works (2)
9. Next Steps

Each `##` heading in the template becomes one section of the document, and the text under it becomes that section's blocks.